**Q: If I restart the Linear bridge from the Claude Managed Agents quickstart mid-run, I'd expect Stop to quit working for that run while the reply still gets posted. Have I got that right?**

Yes. Stop relies on a map from each Linear session to the Claude session working on it, and that map lives in memory. After a restart the bridge has no record of runs started earlier, so Stop says exactly that instead of claiming a stop that did not happen. Reply routing never depends on the map, since it still reads the session's `metadata`. For production, the quickstart's `skill.md` recommends keeping `linear_session_id → session.id` in Redis or a database.